Kofi's first script with the Claude Agent SDK was meant to return one answer. He saved everything it produced into a list and found many objects of different kinds, some labeled as coming from the user although he had typed only one prompt.

That is the normal output of `query()`, in both TypeScript and Python. The call streams messages as Claude works instead of handing back a single reply. The stream contains a system init message, assistant messages, user messages that carry tool results, and a final result message with the session outcome. The extra user messages that puzzled Kofi are the ones carrying tool results. His loop should expect all four kinds and look at the final result message to learn how the session ended.

```typescript
import { query } from "@anthropic-ai/claude-agent-sdk";

const messages = [];
for await (const message of query({ prompt: "List the TODO comments" })) {
  messages.push(message);
}
```